**Q: I'm new to the litigation-legal plugin, and my practice is mostly defense. Can I still use the demand-draft skill, or is it built only for plaintiffs?**

You can use it. The demand-draft skill in the claude-for-legal litigation-legal plugin reads the `## Side` entry in your practice profile and adjusts. Plaintiff/claimant is its default posture, since a demand letter asserts a claim. For defense/respondent users, who may send a counter-demand, a demand for contribution or a demand in an unrelated matter, it confirms before drafting: "You said defense is your default. Is this matter plaintiff-posture for you (you're asserting a claim), or is this a different posture?" For a both/varies profile, it asks per draft which posture applies, because tone and default signer may differ.